The Data Engineering plugin in the Claude plugin marketplace provides over 30 specialized skills. According to its listing, they span five areas: developing DAGs (the pipeline definitions used by Apache Airflow), analyzing data, integrating dbt, tracing data lineage, and deploying Airflow. The listing gives the count as "over 30" without stating an exact number.